**The `anthropic_beta_memory` resource in the Anthropic Terraform provider**

The Anthropic Terraform provider, published in the GitHub repository anthropics/terraform-provider-anthropic, manages an Anthropic organization and its Claude Managed Agents resources as code. It is in public beta, and breaking changes may require updates to a configuration. One of its resources, `anthropic_beta_memory`, manages a memory, which is a text document at a path inside a memory store.

Three arguments are required: `content`, `memory_store_id` and `path`. Two more, `betas` and `precondition`, are optional. The example in the provider's documentation takes the store ID from an `anthropic_beta_memory_store` resource:

```terraform
resource "anthropic_beta_memory" "example_beta_memory" {
  memory_store_id = anthropic_beta_memory_store.example_beta_memory_store.id
  content         = "Re-run a failed job once before you investigate; a second failure is not a flake."
  path            = "/runbooks/flaky-jobs.md"
}
```

The `content` argument holds the memory's text in UTF-8 and may be up to 100 kB (102,400 bytes). Passing `""` creates an empty memory.

The `path` argument places the document within the store, as in `/projects/foo/notes.md`, and is case-sensitive. It starts with `/` and contains 1 to 20 segments, and no segment may be empty, `.` or `..`. The path must be in Unicode Normalization Form C and no longer than 1,024 bytes. Control characters, format characters, and the line and paragraph separators U+2028 and U+2029 are not allowed. The example's `/runbooks/flaky-jobs.md` has two segments, well within the limit.